**Worked Example: Building and Revising an App with the Replit Plugin for Claude**

Suppose a person with an idea for a recipe-sharing website adds the Replit plugin from the Claude marketplace, where it carries the tagline "Turn ideas into apps and websites instantly." The plugin's listing says no coding experience is required. Replit's MCP server, which connects Claude to Replit, lets users create, update, and manage full-stack web and mobile applications from Claude in natural language, so the person works in ordinary sentences throughout.

1. **Describe the app.** The person writes a prompt in Claude explaining what the recipe site should do. The tool whose name matches this step is `create_app_from_prompt`.
2. **Watch it take shape.** A live preview URL is available as the app builds, so the person can look at the site while it is under construction.
3. **Request changes.** Replit says users can iterate on their apps conversationally. The person might ask for a different layout on the recipe pages, a request that fits the name `update_app_using_prompt`.
4. **Ask about the project.** Questions about the project can be put to Replit Agent, which powers the server. The plugin lists a tool called `ask_question`.

Those three tools are part of a set of five. The complete list for the Replit plugin is:

```
create_app_from_prompt
resolve_app_by_name
update_app_using_prompt
ask_question
import-claude-design-from-url
```

Four of the identifiers use underscores, while `import-claude-design-from-url` is written with hyphens.